The single-cell-rna-qc skill in Anthropic's bio-research plugin has a quality control (QC) workflow that leaves four steps out: ambient RNA correction, doublet detection, cell cycle scoring and batch correction. Its scverse QC guidelines list them as advanced QC considerations under the heading "Not Included in This Workflow". For each one, the guidelines name other tools, say when the step applies, and describe its effect on single-cell RNA-seq data.